Low effort was enough on one eval and not on the other. Replaying two measured Claude migrations, the first configuration probed met the quality floor at low effort when the workload was ordinary. When the workload was frontier-hard, low effort fell short and the same tier needed medium effort to pass, by a single point. That first probe, which pairs the highest cost-plausible new-generation tier with low effort, is the entry cell of the model × effort walk.